A scheduled meeting number should not be treated as the identifier of the Zoom recording flow, because the two are not guaranteed to match. The safer route on the Zoom MCP server is to run `recordings_list` and take the identifier from that live listing. The Zoom plugin for Claude, in anthropics/knowledge-work-plugins, prescribes this sequence whenever the target cannot be found by `get_recording_resource`.